**Q: How does a diff review playground keep track of which comment belongs to which line, and what happens when I click a second line?**

In the comment system of the playground skill's diff review template (playground plugin, anthropics/claude-plugins-official), each diff line gets a unique identifier, and a `comments` object maps each lineId to its comment text. Clicking is handled through selection: the `selectLine` function first deselects the previously selected line and closes the active comment box, then selects the new line and activates that line's comment box.

```javascript
const comments = {}; // { lineId: commentText }

function selectLine(lineId, lineEl) {
  // Deselect previous
  document.querySelectorAll('.diff-line.selected').forEach(el =>
    el.classList.remove('selected'));
  document.querySelectorAll('.comment-box.active').forEach(el =>
    el.classList.remove('active'));

  // Select new
  lineEl.classList.add('selected');
  document.getElementById(`comment-box-${lineId}`).classList.add('active');
}
```